Lena orders parts for her bicycle repair shop and searches her inbox several times a day to see what has shipped. She wants an alert, and the emails are predictable enough that no AI judgment is needed. The Package Tracking Watcher example in the Claude Agent SDK email agent demo fits. It is a listener, a TypeScript file with a `config` and a `handler` that runs on an event, stored at `agent/custom_scripts/listeners/package-tracking.ts`:

```typescript
export const config: ListenerConfig = {
  id: "package_tracking",
  name: "Package Tracking Watcher",
  description: "Alerts when package tracking emails arrive",
  enabled: true,
  event: "email_received"
};
```

On each new email, the handler compares sender and subject with `includes()` string checks, searches the body with regular expressions and sends the alert with `context.notify`. It never calls `context.callAgent`, the method that listeners use to prompt Claude, which shows that a listener can work on plain code alone.